**Q: Enabled the Compliance API. Existing Admin API key can't read the Activity Feed. Why?**

Your key predates the switch. On the Claude API, only Admin API keys created after the Compliance API is on can read the Activity Feed, so a key made earlier won't work for it. Anthropic's setup order has two steps. First, an admin turns on the Compliance API on the Compliance page in Claude Console. Second, on the Claude API, the admin creates a new Admin API key. Since you've finished the first step, create a fresh Admin API key now and use that one for Activity Feed requests. Doing the steps in reverse order leaves you with a key that lacks Activity Feed access.